Luis coordinates volunteers for a food bank and keeps hundreds of survey comments in a spreadsheet. He has been copying them one at a time into a chat window and pasting the replies back into cells. He would like to work with Claude from the spreadsheet side, but he does not know where to begin and does not want to build a workbook from a blank page.

Claude for Sheets is the product to look at, and Anthropic provides a template workbook for it. According to the Claude documentation used in the July 2, 2024 Claude Cookbook guide on retrieval augmented generation, the quick way to get started was to make a copy of that Claude for Sheets template workbook. Luis's first step is therefore to copy Anthropic's template and begin working in his own copy.